**Auto save in the file pane**

**Auto save** is an option in the **⋯** menu of the file pane in Claude Desktop's Code tab. By default, edits in the pane save on their own, so no **Save** button shows. Uncheck **Auto save** to save by hand: after changing a file, click **Save** to write your edits or **Cancel** to revert them. If the pane warns that the file changed on disk, choose in the warning whether to save your edits over that version or discard them.